**Q: Does order matter? Can I roll out a server cert on the MCP tunnel first and register its issuing authority in Claude Enterprise afterward?**

Order matters, and it runs the other way. Register the certificate authority (CA) on the tunnel first, then deploy the server certificate that it signed. Requests fail unless that CA is active on the tunnel, so deploying first breaks traffic until the CA is added.

Gather three things before you begin:

- OpenSSL 3.
- An Owner of the organization, who adds the certificate in claude.ai.
- `ca.crt`, the CA's certificate file.

The CA has two conditions of its own. It must be dedicated to the tunnel, and it must meet the CA certificate requirements for MCP tunnels. This applies to Claude Enterprise tunnels that use your own certificates.